Event-type subscriptions on a Claude Managed Agents webhook endpoint are set per `data.type` in the Console under Manage -> Webhooks, and they apply only going forward. When an event is emitted, it goes to the endpoints that are subscribed to its type at that instant and to no others. If no endpoint was subscribed, the event is never delivered. Adding the subscription afterward does not backfill earlier events, so each type should be subscribed before the application needs it.